`ant`, the command-line tool, is an alternative to an SDK for Claude Models on Google Cloud (Anthropic managed). Install it, or update an existing copy, to the latest version first. A version that lacks support for this offering ignores the `ANTHROPIC_GOOGLE_CLOUD_*` environment variables that carry your project and workspace. One of two things then happens. The request goes to the Claude API using any other credential you've set up, or the command fails with an authentication error.